A faulty formula that still holds its old value gets listed by the recalculation script instead of being reported as an error. To avoid that after modifying a worksheet's XML directly, each changed formula should have its `<v>` value element removed. The instruction comes from the xlsx skill in Anthropic's anthropics/skills repository and relates to how its `recalc.py` script treats such cells.